**The shape of `issuer_url` for Okta**

`issuer_url` is the field of an Anthropic federation issuer that names the server whose tokens Workload Identity Federation (WIF) will consider for the Claude API. For Okta, the value must point at a custom authorization server and include its path, `/oauth2/<auth-server-id>`:

```json
{
  "name": "okta-prod",
  "issuer_url": "https://acme.okta.com/oauth2/aus1a2b3c4d5e6f7g8h9",
  "jwks": { "type": "discovery" }
}
```

The Okta org authorization server is not usable with WIF. Okta's built-in `default` server counts as a custom one, and its path is `/oauth2/default`.